**Q: `hook-linter.sh` is the plugin-dev script that checks my hooks.json for syntax errors, isn't it?**

A: No, that job belongs to `validate-hook-schema.sh`, which validates the structure and syntax of `hooks.json`. The `hook-linter.sh` utility looks at the hook scripts themselves and checks them for common issues and best practices. Hook scripts are the files that a command hook, a hook that executes a bash command, runs when a Claude Code event fires. Both tools sit in the `scripts/` directory of the hook-development skill in Anthropic's plugin-dev toolkit (claude-plugins-official repository), next to a third one, `test-hook.sh`, which tests hooks with sample input before deployment.